The Entra ID redirect URI for browser sign-in with Claude Desktop gateway single sign-on must be exactly this value:

```text
http://127.0.0.1/callback
```

It uses `127.0.0.1` rather than `localhost`, and the `/callback` path is part of it. Add it in the registered application's **Authentication** blade: select **Add a platform**, choose **Mobile and desktop applications**, and enter it under **Custom redirect URIs**. The platform choice matters because Entra allows any local port only on that platform, and Claude Desktop picks a free port at sign-in.